`updatedAgent.Version` holds the new version number of a Claude Managed Agents agent, where `updatedAgent` is the first value returned by the Go SDK's beta method `client.Beta.Agents.Update`. The second return value is an error, which the code checks before reading the agent. Because the field is a number, it prints with the `%d` verb. A new version is created when the update changes the agent.

```go
updatedAgent, err := client.Beta.Agents.Update(ctx, agent.ID, anthropic.BetaAgentUpdateParams{
    Version: anthropic.Int(agent.Version),
    System:  anthropic.String("You are a helpful coding agent. Always write tests."),
})
if err != nil {
    panic(err)
}
fmt.Printf("New version: %d\n", updatedAgent.Version)
```